`process_file(path)` below is a Python function written to the "solve, don't defer" principle for scripts bundled in an Agent Skill. It handles its own error conditions instead of failing and leaving Claude to figure things out. On `FileNotFoundError` it prints a message, creates the file with default content and returns `""`; on `PermissionError` it prints a message and returns a default.

```python
def process_file(path):
    """Process a file, creating it if it doesn't exist."""
    try:
        with open(path) as f:
            return f.read()
    except FileNotFoundError:
        print(f"File {path} not found, creating default")
        with open(path, "w") as f:
            f.write("")
        return ""
    except PermissionError:
        print(f"Cannot access {path}, using default")
        return ""
```